**What prompt should I give Claude to add context to a chunk?**

*I'm new to RAG and I get the idea of contextual retrieval, but I have no clue how to word the request. Is there a template I can start from?*

Yes. Claude Academy's "Claude with Amazon Bedrock" course uses this prompt, filled in once per chunk:

```
Write a short and succinct snippet of text to situate this chunk within the 
overall source document for the purposes of improving search retrieval of the chunk.

Here is the original source document:
<document>
{source_text}
</document>

Here is the chunk we want to situate within the whole document:
<chunk>
{text_chunk}
</chunk>

Answer only with the succinct context and nothing else.
```

The opening sentence states the job and its purpose. The document goes inside `<document>` tags, the chunk inside `<chunk>` tags, and the last line restricts the reply to the context snippet alone.